**My eval cost script multiplies input and output tokens by the model's prices. A teammate says that's incomplete because we use prompt caching. What am I missing?**

Your teammate is right: every field in the Claude API's `usage` data needs a price, including the cache-related ones. When pricing a Claude eval run:

- Base input and output tokens are charged at the model's per-token rates.
- Cache writes are priced at 1.25× the input price.
- Cache reads have their own rate, which differs by model, so use the figure for the model you are running.

A script that counts only base input and output leaves out the cache writes and reads. Take all of these token counts from the pilot run's recorded `usage`, and use the prices of the provider that serves your app.